**Q: Our proxy collects the full upstream reply before returning it, and it drops the ping events as noise. Fine for Claude Code?**

Neither behavior meets the requirements for an LLM gateway serving Claude Code. The gateway, meaning the service that forwards Claude Code's requests to the model provider, must stream responses. It has to pass server-sent events through as they arrive instead of buffering the whole response and sending it at the end.

Keep-alive pings are part of what must pass through, so stripping them is also a problem. Turn off response buffering for Claude Code traffic and remove the rule that filters pings, then continue the rollout.